Windsor.ai for Social Media, listed in the Claude marketplace, includes Google Business Profile among the platforms it reports on. A user can ask for Search and Maps views, search keywords, calls, website clicks, direction requests and reviews. Google Business Profile is one of seven platforms that the connector links to for organic social work.